**Q: I just became the owner of our Claude Team plan and I'm new to all this. How do I let people keep working past their limits, ideally without topping up by hand every time?**

Turn on usage credits, which cover usage beyond a seat's included limit. Logged in to your Team organization as an Owner or Primary Owner:

1. Go to Organization settings > Usage and click "Enable" in Usage credits.
2. Pay for usage credits when prompted, since Team plans purchase them in advance.
3. For automatic top-ups, use the auto-reload option: choose "Reload when balance reaches" and enter the amount to reload.
4. Set a monthly spend limit for the whole organization.
5. Enable usage credits for specific users or for the entire organization.